"Road trip planner" is the coordinator agent in the road trip planner quickstart (anthropics/claude-quickstarts), defined in `agents/roadtrip-planner.md` on `claude-sonnet-5`. Its frontmatter declares a multiagent roster with one entry:

```markdown
---
name: Road trip planner
model: claude-sonnet-5
multiagent:
  type: coordinator
  agents:
    - ./plan-reviewer.md
---
```

That entry points to a second stored agent, "Plan reviewer", which runs `claude-opus-5`. When `ant apply` processes the files, it creates the reviewer first and turns the roster path into `{type: agent, id, version}`.